**I'm new to this. Claude Code handed a long export to my MCP server as a task. How will I know it's done, and where does the output go?**

Watch the transcript. Once an MCP task (a long job the server runs itself, Claude Code v2.1.304 or later) ends, a line of this form shows up:

```text
MCP task <server task id> (<server>/<tool>) completed.
```

At that point, ask Claude for the result. Subagents behave differently from the main conversation, where Claude normally keeps working during the task: in a terminal session, a subagent whose tool call turns into an MCP task waits until the result comes back.